**Back to normal speed, but still on Opus**

Marketing writer Ines usually drafts newsletters with Claude in a Slack thread running on Sonnet. Before a deadline she sent `@Claude !fast` for quicker output, and afterward she sent `@Claude !fast off`, assuming everything was as before. A week later she isn't sure which model is answering her.

The footer of each Claude reply names the model the session is on, so she can check there. A session is the conversation that Claude Tag (Claude working in Slack) runs for that thread.

She will see an Opus model. Fast mode, which trades a higher cost per token for faster output, runs on Opus models, so `!fast` moved her session from Sonnet to the newest Opus model she can use. `!fast off` restores standard speed, but the session stays on that Opus model. To return to Sonnet, Ines asks Claude to switch models.